**Just one mug needs a better Etsy listing. `write-pod-listing` is the one to use, correct?**

Correct. In the Print on Demand Listings for Etsy plugin for Claude, `write-pod-listing` is the skill for a single print on demand product, such as a Printify T-shirt, mug or poster. For your mug it writes an Etsy title, 13 tags and a description. It also saves that text to Printify, but the save comes after your approval. If you later need text for a group of products, the plugin has a separate skill, `write-many-pod-listings`, which covers up to 20 Printify products at once.